The Owkin connector for Claude, which gives access to AI agents built for biology, is presented in its marketplace listing as a link between data and patient grouping. In the listing's words, the connector is to be used "to bridge the gap between raw biological data and actionable patient stratification, starting with histopathology." Histopathology is thus named as the starting point.